**Pairing session: why are EFS requests being refused?**

Two engineers at a platform that serves Claude to end customers discuss Enterprise Frontier Safeguards (EFS) on Claude Models on Google Cloud (Google managed). EFS is in beta (Preview on Google Cloud) and stores retained data in the platform's bucket. Their Python SDK call, with Google Cloud support installed, is:

```python
from anthropic import AnthropicVertex

client = AnthropicVertex(project_id="my-project", region="us")
message = client.messages.create(
    model="claude-fable-5-2",
    max_tokens=256,
    messages=[{"role": "user", "content": "Hello"}],
    user_profile_id="uprof_011CZkZCu8hGbp5mYRQgUmz9",
)
```

**Mina:** Could I point this at a different region?

**Tom:** Only one where we saved a bucket. If you get `storage_bucket_required`, check that the region's bucket is active and that we turned EFS on for the project.

**Mina:** What about `storage_not_approved`?

**Tom:** Look at the end customer's user profile. The request has to name an active one, and a newly created profile can need a minute or more to reach Google Cloud.

**Mina:** Say someone removes access to the bucket on a Friday night.

**Tom:** We restore it and tell our Anthropic account team right away. The grace period is up to 24 hours. Past that, end customers on that bucket have requests refused for the models that EFS covers, and records that go unwritten for 72 hours are lost.

**Mina:** Is our own encryption key handled the same way?

**Tom:** It's faster and broader. Refusals can begin within about an hour and can apply to any Claude model for the end customers using that key. They continue until the key works again.